CodeWords is an AI workflow automation platform made by Agemo, a small software company based in Europe. It runs on the Claude Platform from Anthropic. People without technical training use CodeWords to create automations by chatting with a conversational AI, and the product is the subject of an Anthropic customer case study.